**CONTRIBUTING.md in the Zoom plugin**

CONTRIBUTING.md is the contribution guide of the partner-built Zoom plugin, which lives at `partner-built/zoom-plugin` in the GitHub repository anthropics/knowledge-work-plugins. It sets out guidelines for contributing to the Zoom Developer Platform Agent Skills. The file names three ways to take part: submit a pull request with improvements, raise a GitHub issue for bugs, gaps or enhancement ideas, or share feedback and improvement suggestions on the Zoom Developer Forum at devforum.zoom.us.